**Resuming the same memory in a new conversation**

*I've built plenty of tool integrations, but I'm unsure about one thing in the Claude API memory tool. What makes tomorrow's conversation pick up the memory written today?*

Two conditions make that happen. First, the later conversation sends the same `tools` entry as the earlier one:

```json
{"type": "memory_20250818", "name": "memory"}
```

Second, your handler, the code in your application that runs Claude's memory operations, serves the same store. The memory lives entirely in your application, so continuity depends on the handler mapping `/memories` to the storage that holds the earlier files. If you map that prefix onto a per-user directory, for example, serve that user's directory again in the new conversation.